**Giving a Claude Code subagent a memory of its own**

A subagent in Claude Code can keep notes apart from the main session's auto memory, which lives in `~/.claude/projects/`. Two conditions apply: auto memory has to be on, and the subagent's frontmatter has to set `memory: project`. The subagent then reads from and writes to a `MEMORY.md` of its own, in a directory named after it under `.claude/agent-memory/`.